**Q: Someone in our dev chat said Claude Sonnet 5.6 always has thinking enabled. Did I hear that correctly?**

You did. Anthropic's changelog announcement stated, "Thinking is now always on in Sonnet 5.6." Thinking refers to the reasoning the model does in producing its answer. The statement named only Claude Sonnet 5.6, whose model ID on the Claude Platform is `claude-sonnet-5-6`, although the announcement also introduced Claude Opus 5.6. A related change in that announcement covered both models: on the Claude Platform, thinking summaries no longer stream with either Claude Opus 5.6 or Claude Sonnet 5.6.